Grocery chains embed a meal-planning assistant in their shopping apps, and the startup behind it runs Claude through Claude Platform on AWS. To prepare for a chain that wants a say in where its safety data lives, an engineer has begun a hand-kept spreadsheet of which models might qualify.

The feature in question is Enterprise Frontier Safeguards (EFS), which stores an eligible customer's safety data in a bucket held by the startup or the chain. On Claude Platform on AWS, EFS for customer traffic is in beta on the Messages API, and its model support is given as "All models" rather than as a short list of names.

The startup still needs Anthropic's approval and follows the setup for other platforms. If it hopes to use one user profile for the whole application, it should ask its account team first, as on any cloud platform.